**Pretty sure you only learn how many tokens a text has after sending it to Voyage for embedding. Correct?**

That's mistaken. The `voyageai` Python package can count tokens in a string before you embed it. The Voyage AI embeddings guide in the Claude Cookbooks shows how: create a client, then call its `count_tokens` method.

```python
import voyageai

vo = voyageai.Client()
total_tokens = vo.count_tokens(["Sample text"])
```

Even a single string is passed inside a list, as `["Sample text"]` is here. The count can be compared with the limits that the same guide lists for the `embed()` function, where the total number of tokens in the list of texts is currently at most 320K for `voyage-2` and 120K for `voyage-code-2`.